**Locking a channel's reply behavior**

An organization can stop Slack channel members from altering when Claude Tag replies. Once the lock is on, Claude turns down requests made in Slack to change **How Claude participates**, whoever makes them, and members lose that control on the Configure page. A channel manager keeps it on the Configure page of an assigned channel, while Owners and Claude Tag admins keep it in Claude Tag admin settings. An Owner or Claude Tag admin applies the lock to one channel, a workspace, or all of Slack by setting **Channel member edits** to **Block**.